Seat tiers in Claude for Government allow certain models, but that allowance has no bearing on which model answers administrators in the admin portal's question panel. For that panel, Ask Claude, the model is selected by Anthropic. The endpoint serving it is located within the FedRAMP High boundary of Claude for Government, and it receives the question, the earlier conversation, and the data read to answer it.